Adaptive thinking scales with the request. Claude considers how complex the input is and whether reasoning would make the answer better, then thinks accordingly. One test at the default effort illustrates the spread on Claude Platform:

| Request | Thinking tokens |
| --- | --- |
| Question about a capital city | 0–6 |
| Pricing problem with two options | 90–163 |

These figures come from a single test, and the low end of the first row shows that a factual question can get no thinking.